Getting insights as quickly as opening an email, rather than building reports from scratch, was the aim that technical leader Setareh Lotfi gave for automating reports. When Anthropic published the case study quoting Lotfi, the company was also developing new sentiment analysis capabilities and launching APIs with major high-frequency trading hedge funds. These plans belonged to Aura Intelligence, a user of Claude in Amazon Bedrock.